**Cleaning up test images after a prototype**

*Hackathon's over. Some pictures went to Claude inline as base64, others through the Files API. Can I wipe both sets? And did my doodles end up as training data?*

One set only. Images you uploaded with the Files API, the ones you reference by `file_id`, can be deleted there. That is the single exception: otherwise you can't delete images you've uploaded to Claude, which includes those embedded as base64 in requests. The "API and data retention" documentation covers how long images are kept.

As for the doodles, Anthropic does not use uploaded images to train models. Its privacy policy page explains how uploaded images and other data are handled.